**I'm fairly new to plugins, so forgive the basic question. If I add the Mailtrap plugin, what kind of thing is it technically, and what would an AI assistant be able to do with it?**

Technically, the Mailtrap plugin is an MCP server, where MCP stands for Model Context Protocol. It supplies AI assistants with three abilities. The first is sending emails, which goes through Mailtrap's delivery API. The second is testing emails, which uses Mailtrap's sandbox environment, the testing side of the platform. The third is managing email templates, covering four operations: create, update, delete and list. You can find the plugin in the Claude marketplace on claude.com under the name Mailtrap.